To administer a Claude Console organization from a terminal, open a shell that you keep for admin work, since two steps change its environment. First record the currently active profile, shown with an asterisk by `ant profile list`, because you will return to it afterward. Then run `unset ANTHROPIC_API_KEY` and sign in under a separate profile with `ant auth login --profile admin --admin`. The last step is `export ANTHROPIC_AUTH_TOKEN=$(ant auth print-credentials --profile admin --access-token)`. The exported value is the `ant` CLI's access token with the `org:admin` scope.